After months of refining a restaurant group's menu with Claude on a Team plan, the head chef wants ideas that owe nothing to those earlier chats. He also doesn't want a wild brainstorm to color later work.

Incognito chat in the Claude app gives him a clean slate: it neither uses nor adds to memory, the feature through which Claude remembers projects and preferences. His regular memory and conversation history remain untouched. Anthropic suggests Incognito chat for sensitive brainstorming, confidential strategy discussions, or simply a fresh conversation without context from previous chats, which is the chef's case. One condition applies to him. For people using memory on a Team or Enterprise plan, standard data retention settings apply, so his organization's usual settings still hold during an Incognito chat.